**Content the job-post-builder skill leaves to the user**

Anthropic's small-business plugin, kept in the GitHub repository anthropics/knowledge-work-plugins, includes a skill called job-post-builder. A reference file for the skill, `gotchas.md`, names five pitfalls for Claude to avoid: DocuSign login state, missing candidate details before entering the browser, re-asking for context already provided, silently expanding the user's existing format, and inventing compensation figures. The last two concern the content of hiring documents, and both tell Claude not to supply decisions that belong to the user.

The first of these is about layout. The skill has a reference structure in `job-post-structure.md`, but a user may already have a job post on file in a shorter format. Claude is told not to enlarge that format quietly. It should map the existing format against the reference, work out which parts are missing, and ask a single question about whether to add them or keep things as they are. The file treats the user's format as the source of truth, reasoning that a silent override may conflict with internal HR or legal standards the user hasn't mentioned.

Pay is the second matter. When no compensation has been provided, the job post is to carry no salary range at all. The offer letter gets a bracketed placeholder instead of a number:

```
[ANNUAL SALARY — confirm with HR]
```

A line such as "USD 120,000–USD 150,000 DOE", written when the user gave no range, is the file's example of the mistake. The skill's instruction reads "Don't invent a range," and the reason given is that made-up compensation figures create legal and HR liability.